Trusted-device protection restricts a claude.ai project in the new projects experience so that people can use it only on a device they registered as trusted. An Admin API key isn't tied to any device, so the project tag endpoints (beta) answer requests for a protected project's tags with `404`, the same error that a deleted project returns. The tags stay on the project. No API reveals which projects have this protection.